**Lost the plan tab in Claude Code for VS Code. How do I get it back, and can I still comment?**

Use the plan title. Claude Code 2.1.336 changed the plan title in the VS Code extension so that it brings back the plan tab. The change applies to the new look, the extension's updated appearance, and is not described for the old look.

Comments come with a condition: they are available in the plan tab while the plan waits for approval. So if Claude has proposed a plan and you have not yet approved it, the plan title returns you to the plan tab and you can comment there.